A real estate agency runs virtual home tours in the browser, and its developer, Marco, wants agents to type to the whole tour group, answer one buyer separately and pass along a floor plan.

In the Zoom Video SDK for Web, `ChatClient` covers those jobs. The API reference in the partner-built Zoom plugin (anthropics/knowledge-work-plugins) lists four methods, each returning `ExecutedResult`. With `chatClient` holding a `ChatClient`, they look like this:

```typescript
chatClient.send(message);                  // send to all
chatClient.sendToUser(userId, message);    // send to one user
chatClient.sendFile(file, receiverId);     // send a file
chatClient.downloadFile(fileUrl, options); // download a file
```

For incoming traffic, Marco subscribes through the `VideoClient` method `on(event, callback)`. The `chat-on-message` event signals a received message and carries a `ChatMessage` payload. A second event, `chat-privilege-change`, reports that the chat privilege changed, and its payload is `{chatPrivilege}`.